At a small design agency, the product manager is sketching a to-do tool for the team's Zoom chat. When someone adds a job, the announcement should come from that person. When a deadline arrives, a reminder should appear with something to click. He wants to know how to divide the work.

The API Selection Guide in the team-chat skill of the partner-built Zoom plugin, part of the anthropics/knowledge-work-plugins repository, uses a task management app as its example of combining Zoom's two chat APIs. The Team Chat API, which sends messages as the authenticated user, handles creation, and the message appears as "User created task #123". The Chatbot API, which sends messages as a bot, handles reminders:

```
Task #123 is due today [View] [Snooze]
```

The split follows what each API supports: only the Chatbot API can send buttons, and the Team Chat API makes a message appear as the user's own.